Session status events among Claude Managed Agents webhooks (beta) include:

- `session.status_run_started` fires at every transition to `running`.
- `session.status_idled` fires when the agent awaits input.
- `session.status_rescheduled` fires when the session retries automatically after a transient error.
- `session.status_terminated` fires after an unrecoverable error or archival.

The first two are spelled differently on the session's event stream, where the matching events are `session.status_running` and `session.status_idle`.